Checking a skill URI such as `skill://acme/billing/refunds/SKILL.md` means applying a different test to each directory segment. `refunds`, the last one, is the skill's name and has to pass the Agent Skills naming rules, a MUST-level requirement. `acme`, the first one, should qualify as an RFC 3986 `reg-name`. `billing`, in between, should be a valid URI path segment. Those two prefix checks are SHOULD-level, and the prefix faces no additional restrictions. These are the `<skill-path>` constraints in SEP-2640 (MCP Skills Extension, created 2026-04-23).